**Q: Downloaded tens of thousands of articles, only 500 survive. Bug? (Claude Cookbook, Claude + MongoDB RAG notebook)**

That cut is deliberate. The March 2024 Python notebook limits its demo to 500 documents because the VoyageAI API, which it calls to create the embeddings, has a rate limit. This code trims the pandas DataFrame `combined_df` before any embedding happens:

```python
max_documents = 500
if len(combined_df) > max_documents:
    combined_df = combined_df[:max_documents]
```

When the DataFrame has more than 500 rows, the slice keeps the first 500. A DataFrame with 500 rows or fewer passes through unchanged. VoyageAI describes its rate limits at https://docs.voyageai.com/docs/rate-limits.